The `read:compliance_org_settings` scope no longer grants access to anything it once unlocked on the effective organization settings endpoint of Anthropic's Compliance API. That endpoint required it, as a separate scope, before June 30, 2026. It has since been retired, and it cannot be selected or granted when a key is created. A key whose only scope is the retired one receives 403 Forbidden. The remedy is a new Compliance Access Key created with `read:compliance_org_data`.